Keeping context lean for long-running agents is a skill that Anthropic said it would teach through live demos at Code with Claude. Three techniques are offered for that job, namely tool search, programmatic tool calling and compaction. They appear together in the description of the session "Getting more out of Claude Platform," which also covers prompt caching and the advisor strategy.